Tomás, a contractor setting up infrastructure for a small publisher, wants to know the least he must fill in to register his client's identity provider with their Anthropic organization. He also wonders whether he can reuse a label that a colleague already picked.

In the Anthropic Terraform provider (public beta), the `anthropic_federation_issuer` resource records an external OIDC identity provider that the organization trusts. It has two required arguments, both strings:

- `issuer_url` is the value matched against the `iss` (issuer) claim of the JSON Web Token. It must match that claim exactly.
- `name` is a slug identifier made of lowercase letters, digits and hyphens.

He cannot reuse the colleague's label. The `name` must be unique within the organization, and a duplicate name returns 409. A name such as `github-actions` fits the allowed characters.